Olu is writing the startup script that runs when each new VM comes up for the first time. The machines run Claude Code sessions from a prebuilt Debian image, and the credential they need lives in his team's secret manager, not in the image.

For a Claude Code self-hosted runner behind the self-hosted Agent Proxy (public beta), the first-boot step runs as root on the VM. It adds the proxy's hosts entry, pipes the secret that the runner starts with into its file, and starts the unit:

```bash
echo '<proxy-ip> <proxy-host>' >> /etc/hosts
<secret-command> | install -D -m 600 -o claude -g claude /dev/stdin /etc/claude/environment-secret
systemctl start claude-runner
```

Olu replaces `<secret-command>` with whatever command reads the secret from his secret manager. The order matters, since the secret must be in place before the unit starts. He starts the unit only once per VM. These commands are for Debian or Ubuntu on x86-64.